**Is SEP-2085 still the rulebook for how MCP governance works, or is it just history?**

Treat it as history. SEP-2085, titled "Governance Succession and Amendment Procedures", is a Process-type SEP for the Model Context Protocol. David Soria Parra both authored and sponsored it, it was created on 2025-12-05, and it was submitted as PR #2085. Its status is Final, so it is kept as a record of the design as it was accepted. Anything changed after finalization does not show up in it. For authoritative requirements, check the current MCP specification and its changelog.